# Decision guide: FIPS and GovCloud settings for Bedrock in the Claude apps gateway

A Bedrock upstream in the Claude apps gateway can make two kinds of AWS call: model requests, and, when `assume_role` is set (Claude Code v2.1.281 or later), calls to STS for the assumed role's credentials. A different setting moves each kind to its FIPS endpoint.

| Goal | Setting |
| - | - |
| Model requests on the FIPS endpoint | Upstream `base_url` set to `https://bedrock-runtime-fips.<region>.amazonaws.com` |
| STS calls on the FIPS endpoint | `AWS_USE_FIPS_ENDPOINT=true` in the gateway's environment |
| Bedrock in AWS GovCloud (US) | Upstream `region` set to `us-gov-west-1` or `us-gov-east-1` |

The environment variable does not move model requests, so it can't replace `base_url`. For STS, use the variable rather than `use_fips_endpoint` in an AWS config file. The STS endpoint that the gateway calls is regional, `sts.<region>.amazonaws.com`, and the gateway's network must reach it.

Choosing GovCloud brings further edits. Models use `us-gov.` inference profiles instead of the built-in catalog's `us.` profiles, and `aws bedrock list-inference-profiles --region <region>` shows the ones your account has. IAM permissions take `arn:aws-us-gov:` where they had `arn:aws:`, and `us-gov.anthropic.*` where they had `us.anthropic.*`.

The `role_arn` key in `assume_role` accepts either an `arn:aws-us-gov:iam::` or an `arn:aws:iam::` ARN. That role needs the upstream's Bedrock permissions, `bedrock:CountTokens` among them, and `bedrock:ApplyGuardrail` if the upstream sets `guardrail`.

If upstreams outside GovCloud remain in `gateway.yaml`, a developer's entire conversation can reach one of them unannounced unless `groups` lists prevent it (v2.1.314 or later on the gateway server).